**Keeping Claude Code clients on a fixed version alongside Claude apps gateway**

Update checks made by developers' Claude Code CLIs aren't part of the traffic that Claude apps gateway carries. An organization that wants to control client versions handles it in two steps. First, it pins the version through its own distribution of Claude Code. Second, it blocks updates in the CLI by giving the value `1` to the `DISABLE_UPDATES` variable.